**Q: I've heard Anthropic doesn't train its models on what enterprise customers type into Claude. True?**

True, with the condition "by default." Anthropic's Claude enterprise solutions page says: "Your prompts, data, and results are not used to train our models by default." It repeats the point in its security and compliance answers, stating that inputs and outputs are not used to train Anthropic's models by default. The statement covers both directions, meaning what an enterprise customer sends to Claude and what Claude returns. For anyone who wants to review Anthropic's data practices, the page points to the company's Trust Center.